**Content blockers and Claude for Outlook**

Content blockers, with ad blockers as one example, can interfere with the Claude for Outlook add-in. Some of them stop Claude from searching, reading attachments, or changing an open draft, and they can do this even when the browser is current. Turn the content blocker off, then reload the page or restart Outlook, and repeat your request.